A technical writer, Fernanda, is documenting how Canopy handles time-boxed work cycles and the Kanban view, and she needs the routes for both.

Canopy is the JIRA-like project management app described in `prompts/canopy/BUILD_PLAN.md` in the archived repository anthropics/riv2025-long-horizon-coding-agent-demo. Its route map, `shared/src/endpoints.ts`, which links each route to Zod schemas, has three sprint endpoints and two board endpoints.

Sprints:
- `createSprint`: POST `/projects/:id/sprints`
- `listSprints`: GET `/projects/:id/sprints`
- `updateSprint`: PUT `/sprints/:id`

Boards:
- `getBoard`: GET `/projects/:id/board`
- `updateBoard`: PUT `/boards/:id`, with body `UpdateBoardSchema`

Creating, listing and fetching go through the project's id, while both updates use the sprint's or board's own id. Fernanda notes one spelling detail: the fetch path ends in the singular `board`, and the update path uses the plural `boards`.